`CLAUDE.md`, as written by the `start` skill of Anthropic's productivity plugin, is Claude's working memory and runs about 50–80 lines. It follows this template:

```markdown
# Memory

## Me
[Name], [Role] on [Team].

## People
| Who | Role |
|---|---|
| **[Nickname]** | [Full Name], [role] |

## Terms
| Term | Meaning |
|---|---|
| [acronym] | [expansion] |

## Projects
| Name | What |
|---|---|
| **[Codename]** | [description] |

## Preferences
- [preferences discovered]
```

The five headings cover the user, colleagues, terminology, projects and preferences, filled from everything gathered during setup.